A build engineer's Claude Code plugin repeats a command the model had just proposed, and a one-line refusal comes back mentioning `tool.run`. He wants to know who decided and what he should change.

Claude Code's sec-default mod decided. When an effect of a person's mod (a hook-based plugin) matches a model call it remembers, it asks `$.tool.check` past the user tier, where people's installed plugins sit, on the rules alone. Where an `mcp__` tool's text goes to a shell, the check is made as Bash. An allow passes. Anything else is refused in one line that names `tool.run`, the event where a mod serves a call that was allowed, so that is where his plugin should do the work. A repeated `$.agent.call` is handled differently: it is not refused, and is checked as the model's call is.